A hobbyist astronomy club runs an observation-log agent on Kubernetes, with credentials stored in plain text and no key. A volunteer now wants to set `git.allowed_hostnames` and assumes nothing else has to change.

That edit brings in a key requirement. On a self-hosted Claude Managed Agents server, `store.allow_unencrypted_credentials` (a `postgres` backend setting) lets the server start without `store.credentials_encryption_key`, but a key is still needed in four cases:

- `git.allowed_hostnames` is set.
- The database has had a key at any point.
- The deployment runs on Docker Compose.
- OAuth credentials are stored without a secret manager.

The club must therefore supply a key, 32 random bytes in base64, through the environment-only `CMA_STORE__CREDENTIALS_ENCRYPTION_KEY`. On Kubernetes, the Secret that holds the server's keys must have an entry of that name in any case, even an empty one.